`client_secret` is the field sent by a Sign in with Claude app (Claude Platform, beta) that has a client secret. It takes the place of two fields, `client_assertion_type` and `client_assertion`, which apps use when they authenticate with a client assertion, a short-lived JWT from an identity provider. A public client is a third case. It has no client assertion, so it omits both assertion fields and also removes the function that reads the assertion file.